**Q: New to this, sorry. Our Bedrock agent has a custom tool, and I'd like to see its details from Terraform. Which fields come back for it?**

Four fields come back, all read-only. The Anthropic Terraform provider offers the `anthropic_beta_bedrock_agent` data source for retrieving a Managed Agents agent on Amazon Bedrock by its `agent_id`. Within that data source's `tools` list, the nested schema `tools.custom` describes a custom tool:

- `name` (String)
- `description` (String)
- `input_schema` (String), the JSON Schema for the tool's input parameters
- `permission_policy` (Attributes), the permission policy for this tool

The first three are plain strings, and `permission_policy` is the only nested one. It can be absent when no policy was set, which means `always_allow`.